Anthropic's product-management plugin includes a metrics-review skill that names six dashboard anti-patterns, meaning design habits to avoid. They are vanity metrics, too many metrics, no comparison, stale dashboards, output dashboards, and one dashboard for all audiences. The list appears among the skill's dashboard design principles, which aim at a dashboard that answers the question "How is the product doing?" at a glance.